**I'm getting good results from Claude Cowork, but my teammates are still hesitant about Claude. Anything I can do besides nagging them?**

Show them something that you built. The Claude Academy course "Introduction to Claude Cowork" names three things that are worth sharing with a team:

- a use case that you found valuable
- a workflow that produced great results
- a skill that you've built

Any of these could be what your colleagues need to get more comfortable working with Claude. The course counts sharing as one of its "try it now" exercises, next to setting up memory, scheduling a task and installing a plugin, and it suggests doing one of them within the week.